Checking in an invited visitor takes a single POST request in the Zoom Rooms API. The caller starts from the invitation's own path, `/visitor/invitation/{invitationId}`, and adds `/checkin`, giving `POST /visitor/invitation/{invitationId}/checkin`. The partner-built Zoom plugin's Rooms reference (`rooms.md` in the anthropics/knowledge-work-plugins repository) summarizes the call as "Check in a visitor" and gives its operation ID as `checkinVisitor`.